**Limiting access for enterprise users of a connector**

Suppose a developer's remote MCP server gains several enterprise customers on Claude, and each person should reach only certain things. The way to enforce that is the permissions the service already keeps for each user, and creating an OAuth app per tenant is unnecessary. Unless the connector's listing requests credentials when the connection is made, all of those customers sign in through the one shared OAuth application.